An interior-design assistant renders a photorealistic living room, which takes several minutes. In one response, `claude-opus-5-6` calls both `render_room` and a quick `lookup_paint_color` tool, and the developer holds both answers until the render finishes, so the client sees nothing.

Async tools on the Claude Messages API let the paint answer through early. The application makes the render call async through its first result: a `tool_result` block with `"status": "running"` and short content saying that the work is underway, with a job ID. The ordinary result for `lookup_paint_color` goes in that same message, as usual. A second `tool_result` block for the render call carries the outcome later.

The definition of `render_room` doesn't change, but it must be a custom tool defined in the request, and `tools` must declare the `wait_20261101` wait tool. Claude Opus 4.8 and newer models support this, with no beta header.